A `tool_result` block flagged `is_error: true` hands Claude both the flag and the error text from a failed tool. From there Claude can retry with corrected input, ask the user for clarification, or explain the limitation. In Anthropic's Claude API calendar example on `claude-opus-5-6`, the error "Too many attendees (max 10)" leads to a reply saying that the calendar only allows 10 attendees per event, with an offer to split the meeting into two sessions or let the user choose 10 people to prioritize.